`kubernetes/chart` is the sandbox chart for self-hosted Claude Managed Agents. After `cma-values.yaml` names the `runc` (standard container runtime) class, update the chart from the top directory of the archive for your server's release:

```bash
helm upgrade cma kubernetes/chart --namespace cma -f cma-values.yaml --wait
```

A first install uses `install` where the command says `upgrade`. On an existing Amazon EKS install, the update removes the `gvisor` class. Hold off until you are done with the sessions that use that class.